**For a code review: in which cases can Claude's SDK tool runner execute calls from a turn that failed schema enforcement? I believed it was never.**

Normally the beta tool runner doesn't run tool calls from a turn that stops with `schema_enforcement_failed`, which models later than Claude 5.5 can report on a schema mismatch. Four exceptions exist:

1. SDK versions released before August 26, 2026 can run them, even an unfinished call. Use the latest version.
2. In Python and TypeScript, `generate_tool_call_response()` / `generateToolResponse()` runs them; call it only on `tool_use`.
3. In TypeScript and PHP, adding the turn as the last message via `pushMessages()` or `setMessagesParams()` runs them; omit the turn.
4. In Python and TypeScript, `run_tools_eagerly` / `runToolsEagerly` can run a complete call before the turn stops; keep it off for tools with side effects.